# Worked Example: Four Outputs from One .NET Inventory Application

Suppose a team is writing a .NET application for a warehouse and has added the DevExpress Office & PDF File API plugin from the Claude marketplace. The application has four document jobs, and each one maps to a different skill in the plugin.

**Job 1: shelf labels.** Each product needs a Code 128 image and a QR code. The relevant skill is `devexpress-office-file-api-barcode`, built around the DevExpress Barcode Generation API for producing barcode images in code. Both formats are among those it names, together with Data Matrix, EAN, UPC, PDF417, Aztec and GS1.

**Job 2: the full stock report.** The report is a large Excel file written row by row. This fits `devexpress-office-file-api-excel-export`, which is intended for large Excel reports and sequential row writing. The underlying DevExpress Excel Export Library streams the file as it generates it and has a low memory footprint.

**Job 3: a combined delivery packet.** Several PDF files have to become one. Merging is among the operations of the DevExpress PDF Document API, which also creates, reads, edits, signs and extracts content from PDF files programmatically. Its skill is `devexpress-office-file-api-pdf`.

**Job 4: a monthly slide deck.** The application updates an existing PowerPoint file and exports it. The skill for this is `devexpress-office-file-api-presentation`, which targets the DevExpress Presentation API. That API creates, reads, modifies and exports presentations programmatically, and Microsoft Office is not required for it.